Name, description and sandbox path are what an agent gets for every skill found in a GitHub repository mounted on a Claude Managed Agents (beta) session. Take a repository holding a `release-process` skill with a `run_checks.sh` script. The agent knows that the skill exists and where it sits. If the user then asks for something that fits the skill, the agent reads the file that defines it, `SKILL.md`, along with whatever scripts and resources the skill includes.